**"The old code is the spec" (Claude Code Migration Kit)**

"The old code is the spec" is a standing rule in the CLAUDE.md of Anthropic's Claude Code Migration Kit. The original code stays runnable until behavior matching, the last of the kit's six steps, is done. When a test fails on the new code, Claude runs it on the old code before classifying it; if it fails there too, the failure is inherited. The rule forbids skipping, deleting or weakening a test to make a queue shrink. Tests that are slow but pass go in a ledger, not a commit.